`deployment_run.started`, `deployment_run.succeeded` and `deployment_run.failed` are Claude Managed Agents webhook types for individual runs of a scheduled deployment. They fire for scheduled runs only; manual runs do not emit `deployment_run.*` events. A run's `.succeeded` or `.failed` event carries the same `data.deployment_run_id` as its `.started` event, which lets a handler pair a run's result with its start.